**`data`, `next_page` and `prev_page` in the List Sessions response**

`data`, `next_page` and `prev_page` are the top-level fields returned by List Sessions (`GET /v1/sessions`) in the Claude API's Managed Agents beta. `data` is an array of `BetaManagedAgentsSession` objects. `next_page` is an opaque cursor for the following page and is null when no more results remain. `prev_page` is an opaque cursor for the preceding page and is null on the first page. The excerpt shows the two cursor fields.

```json
{
  "next_page": "page_MjAyNS0wNS0xNFQwMDowMDowMFo=",
  "prev_page": "page_MjAyNS0wNS0xM1QwMDowMDowMFo="
}
```